Indexing a software repository so that a Claude-based tool can search it calls for embeddings suited to code. Anthropic offers no embedding model, but Voyage AI by MongoDB has one optimized for code retrieval and for agentic coding applications. Its context holds 32,000 tokens, and its vectors have 1024 dimensions by default, with 256, 512, and 2048 also supported; the previous-generation `voyage-code-3` shares those numbers. The latest-generation model for this work is `voyage-code-4`.